**Registering a client by hand for Claude sign-in**

Three actions prepare a manually registered client for an MCP connector in Claude Enterprise: register it with the authorization server, enter `https://claude.ai/api/mcp/auth_callback` as its callback URL, and write down the client ID. The work is needed when the server offers no dynamic client registration and also doesn't accept Claude's OAuth client, which relies on a Client ID Metadata Document. A client created this way is known as your own OAuth client.